**Restricting a tool parameter to a fixed list of values**

A unit converter should accept only `length`, `temperature` or `weight` as its category. How a Claude Agent SDK custom tool declares such a limit depends on the language. Python developers have to give up the short name-to-type dict, which has no way to express allowed values, and pass `@tool` a full JSON Schema dict whose property includes `"enum": ["length", "temperature", "weight"]`. TypeScript developers write the limit in the Zod schema with `z.enum()`:

```typescript
import { z } from "zod";

const schema = {
  unit_type: z.enum(["length", "temperature", "weight"])
};
```